Putting a variable under `env` in a Claude Code settings file doesn't work for names that Claude Code takes solely from the environment it was launched in. Every file is ignored for these, including `~/.claude/settings.json` and managed settings. The group includes the pair `CLAUDE_CODE_WARN_MEMORY_FREE_GIB` and `CLAUDE_CODE_WARN_DISK_FREE_GIB` (v2.1.304 or later), `CLAUDE_CODE_PROJECT_DIR_NAME` (v2.1.234 or later), `CLAUDE_CODE_EVEN_MORE_DANGEROUSLY_SKIP_PERMISSIONS`, and `CLAUDE_CODE_RESTRICTED`.